# Code review: attributing a repository's Claude Code spend to a project

A pull request at an eligible Claude Enterprise organization adds this to the repository's `.claude/settings.json`, so that Claude Code usage counts toward a Claude project and its tags (the codes that spend is reported under):

```json
{ "attributionProject": "PROJECT_ID", }
```

**Blocking: remove the trailing comma.** The file has to stay valid JSON, and a stray comma can break Claude Code on that computer. The corrected line is:

```json
{ "attributionProject": "PROJECT_ID" }
```

**Check the ID.** `PROJECT_ID` is the part of the project's URL that follows `/project/`, ending before any question mark.

**Blocking: the project named here is private.** Claude Code and Cowork usage on a person's own computer counts only toward a project that person can open. For everyone else, usage shows as "Not in a project," or as "No tag" when grouped by a tag. Either share the project with everyone who uses this file, which lets them see its contents, or point the setting at a separate project kept just for tracking spend.

**Tell the team to trust the folder.** A repository setting takes effect only after each person trusts the folder when Claude Code asks. With no project or tag set, usage isn't tagged, and no warning appears unless the organization requires a tag.

**Alternatives.** Putting the line in `~/.claude/settings.json` applies it across repositories. In Claude Code 2.1.345 or later, someone signed in with their Claude account on their own computer can run `/project` with the project's ID or URL, which lasts until Claude Code restarts. Adding `--save` in the terminal keeps it for that folder. `/project` can't change a project that an admin set with `attributionProject`.